To diagnose how audiences and placements are performing on Pinterest, the Pinterest Ads Optimizer - Automations.app plugin works from ad group reporting that is comparable. This is the job its Claude marketplace entry assigns to one skill out of the plugin's 12, all of which are read-only. The identifier of that skill is `pinterest-ads-audience-placement`.